A security researcher, Jonas, found a flaw in an SDK hosted in a Model Context Protocol (MCP) repository and filed a private security advisory. He is not sure that the report has reached the person who maintains the affected code.

Vulnerability disclosure routing is in scope for the MCP Security Interest Group. It provides a known point of contact for reporters who have filed a private security advisory against an MCP repository and need help reaching the right maintainer. Jonas has already filed his advisory, so he can ask the group for that help; it is reachable through `#security-ig` on the MCP Contributors Discord. The group also works with the SDK maintainers on coordinated handling of SDK security advisories and on cross-SDK security defaults, and "SDK vulnerability disclosure" is listed as in progress on its discussion agenda.